With no special reason to favor speed, cost or the very hardest long-running tasks, a new Claude API project can start from the recommended default model. That default covers most work, up to complex agentic coding. It needs 30-day data retention, with an exception for organizations that qualify for zero data retention (ZDR) on it. It follows Claude Opus 5.5 (`claude-opus-5-5`) in the Opus line. Its name is Claude Opus 5.6, and requests identify it as `claude-opus-5-6`.